Who sets the retention period for the files that Claude writes under `/memories`? The developer does, because the files sit in storage that the developer's application operates, and that application can, for example, periodically delete files that haven't been accessed in a long time. This client-side arrangement is the data handling detail given for zero data retention (ZDR) of Claude Platform's memory tool. The tool is ZDR eligible, although restrictions apply to Covered Models.